A cloud engineer at a board game publisher is labeling storage buckets so that a cleanup job knows what each one holds. One bucket was connected to the company's Claude workspace, and its contents are encrypted. The engineer needs a name and a description for it.

If the workspace is on Enterprise Frontier Safeguards (EFS), the bucket holds Sealed Safety Data. EFS launched in beta on November 23, 2026, as Zero Data Retention for eligible organizations that use Claude's most capable models. Under EFS, Anthropic doesn't retain prompts and responses. Encrypted copies of them, called Sealed Safety Data, go to a bucket in the customer's own cloud account.

The label depends on each workspace's storage. A workspace on Anthropic-managed storage isn't on EFS, because Anthropic stores that workspace's Sealed Safety Data.